`anthropic.types.beta` in the Python SDK provides the types for a Claude Fable 5.1 agent loop that uses turn-scoped system messages, which are `role: "system"` entries with `clear_at: "next_user_message"` and are in beta. `BetaMessageParam` types the `messages` list, `BetaToolParam` the `tools` list, and `BetaToolResultBlockParam` the tool results. The request enables the beta through `betas`:

```python
import anthropic
from anthropic.types.beta import (
    BetaMessageParam,
    BetaToolParam,
    BetaToolResultBlockParam,
)

client = anthropic.Anthropic()

response = client.beta.messages.create(
    model="claude-fable-5-1",
    max_tokens=16000,
    betas=["mid-conversation-system-clear-at-2026-08-21"],
    tools=tools,
    messages=messages,
)
```